**Q: Our retrieval stack for Claude runs on AWS. What are the steps to deploy Voyage AI embeddings there?**

The route is AWS Marketplace together with SageMaker Studio. The evaluation answers in the Claude Cookbook guide "Retrieval augmented generation" (July 2, 2024), a guide that itself uses Voyage AI embeddings for its retrieval pipeline, give this sequence:

1. Subscribe to the model package on AWS Marketplace.
2. Agree to the terms.
3. Get the Product ARN for your region.
4. Create a JupyterLab space in SageMaker Studio.
5. Upload Voyage's notebook and follow it to deploy.

Pay attention to step 3, where the Product ARN you need is the one listed for your own region.